Putting users on a seat tier in Claude for government can be done in two ways: person by person, or by directory group. This follows the tenant administrator's allocation of seats, each of which entitles one person to use Claude, from the billing account's pool to the organization. The people who make these assignments are the organization's owners.